**`sandbox.allowAppleEvents` and `CLAUDE_CLIENT_PRESENCE_FILE`**

`sandbox.allowAppleEvents` is an opt-in setting introduced in Claude Code 2.1.181. It lets sandboxed commands send Apple Events on macOS. `CLAUDE_CLIENT_PRESENCE_FILE` is an environment variable from the same release. A user points it at a marker file, and mobile push notifications are then suppressed while that user is at the machine.